A nonzero `server.max_connections` (`CMA_SERVER__MAX_CONNECTIONS`) puts a ceiling on the connections that a self-hosted Claude Managed Agents server holds open at once on its listen address. The default of `0` means there is no ceiling. Once the limit is reached, each new connection waits until another one closes or its client gives up. Health probes are counted together with event streams and worker polls, so a low value is risky on Kubernetes, where the kubelet restarts a pod whose probes wait too long.